**Can a report tell which counting rule a chat used?**

An analyst comparing session numbers from late November 2026 could not look up, chat by chat, whether the old or the new counting rule was in effect, because the API did not show it. Figures could mix both rules, since chats switched gradually, existing ones possibly after new ones, and each followed the previous rule until its turn. Earlier activity kept its original counts with no recount. These were the rollout terms of the session counting change for Chat and Cowork unified that the Claude Enterprise Analytics API announced on November 20, 2026.